# Version Checklist: Claude Code CLI Features with Minimum Versions

Several Claude Code commands and output fields depend on the installed version. A team that pins Claude Code can compare its pin against this list.

- **v2.1.208 or later:** `claude auto-mode defaults --label 'Git Destructive'`. The `defaults` command prints the built-in auto mode classifier rules as JSON, and `--label <prefix>` limits them to labels that start with the prefix, case-insensitively. The companion `claude auto-mode config` shows the rules with your settings applied.
- **v2.1.212 or later:** `claude auto-mode reset`, which deletes the `autoMode` section of the user settings file to restore the defaults. It prompts first unless given `-y`/`--yes`, and rules from managed settings or `--settings` remain in force.
- **v2.1.268 or later:** the `configDirectory` field in `claude auth status` JSON, naming the CLI's configuration directory.
- **v2.1.290 or later:** part of a running session's name in place of the ID in `claude attach <id|name>`, which attaches the terminal to a background session.
- **v2.1.316 or later:** `claude auth login`, with no flags and in a terminal, when managed settings require a Claude apps gateway sign-in. If it points to `/login`, run that inside `claude`.
- **From v2.1.318:** the `loginExpiresAt` field in `claude auth status` JSON, holding a stored login's latest expected end date or `null`.

Two commands change the version. `claude update` moves to the latest one. `claude install [version]` installs or reinstalls the native binary and takes `stable`, `latest`, or a number:

```bash
claude install 2.1.118
```

A pin at `2.1.118` is older than every minimum listed above.